**Feature pages as the record of retention**

Each Claude API feature's documentation page carries that feature's retention details. The page says what data is held. Where a specific time to live (TTL) applies, meaning a set period after which the data is purged, the page also gives the duration. A duration appears only in that case, so a feature without a specific TTL is described by what it holds.